**Worked example: checking a meeting decision with the Bota plugin**

This example follows one question through the Bota plugin for Claude, using the behavior that Bota's Claude marketplace listing describes. A project lead recorded several meetings last week on a Bota device and wants to confirm what the team settled on for a launch date.

**Step 1: ask.** The lead types, "What did we decide about the launch date last week?" Asking matters, because the listing states that Claude reads recordings only when the user asks about them.

**Step 2: search.** According to the listing, the search runs across the entire recording history and goes by meaning, not just exact words. The lead therefore does not need to remember the precise wording used in the room. The reply includes the recording that the answer was drawn from.

**Step 3: listen.** The result appears in an interactive Bota card. Pressing Play lets the lead hear the exact moment that matched the question.

**Step 4: read around it.** To see who said what, the lead opens the full transcript, which shows speakers and timestamps. Tapping any line starts playback from that point.

**Where the example stops.** Suppose the lead next wants to send the recording to a colleague or remove an old one. The plugin does not cover either task. Bota is read-only: through it, Claude can search, read and play recordings, but it can't change, share or delete them.